After it writes the practice profile (the file holding a lawyer's setup answers), the `cold-start-interview` skill of Anthropic's litigation-legal plugin has Claude close with a note headed "Your practice profile learns." The note says the profile gets better as the plugins are used. When a skill's output feels off, that is usually a position to tune, and the output will say which one. It ends with this claim: "Ten minutes of setup gets you a working profile. A month of use gets you one that reads like you wrote it yourself." The skill is in the claude-for-legal repository.